A game studio runs a bug-triage agent on Managed Agents through the Claude API. During a session, the agent asks for functions that only the studio's code can perform, such as fetching a crash report from the build server. A developer has begun writing glue code that watches for those requests and dispatches each one by hand.

The session tool runner does this job. It is an SDK helper for Managed Agents that runs the developer's tools for a session's custom tool calls, meaning calls to tools that the developer supplies. Three SDKs have it: Python, TypeScript and Go. The studio's main services are written in C#, whose SDK has a tool runner but is not among the three with a session tool runner, so the developer writes this component in Go. Support is in beta for all models, on the Claude API and Claude Platform on AWS.